What Stays Visible at a Shared Table

Marcus is a freelance illustrator who works at a long shared table in a coworking space. He wants to keep Claude's Personal Finance feature open beside his sketches, and he wonders how much of the screen a neighbor could read if he turned on the setting that conceals his figures.

That setting is privacy mode, part of Personal Finance, which is in beta. Its reach is limited in one specific way: it hides the balances shown in Personal Finance, but it does not hide chats. If Marcus has a conversation with Claude open, the text of that conversation remains readable to anyone glancing over, even with privacy mode on. He can rely on privacy mode for the balances, while the chat window needs his own attention about who can see it.